**Glossary: terms for authenticating Kubernetes pods to the Claude API**

**Workload Identity Federation (WIF).** The Claude Platform feature through which a workload authenticates to the Claude API by presenting a signed identity token. On Kubernetes, that token is a JSON Web Token (JWT) signed by the cluster.

**Self-managed cluster.** A cluster such as kubeadm, k3s, OpenShift or an on-premise distribution. These clusters sign OIDC JWTs for every pod, so any pod can be given a token to use with WIF.

**Projected service account token.** The Kubernetes mechanism that delivers the JWT to a pod. A `serviceAccountToken` projection writes a fresh token to the mount path and replaces it before `expirationSeconds` elapses. Both the audience and the lifetime set on the projection must be the ones the federation rule expects.

**OIDC issuer.** The party named as the origin of the token. In a self-managed cluster this is the cluster's own API server. A cluster running SPIRE is the exception: there the SPIRE OIDC Discovery Provider is the issuer, and the WIF with SPIFFE setup applies.

**Discovery document.** The place where a cluster publishes its issuer URL. This command prints the value:

```bash
kubectl get --raw /.well-known/openid-configuration | jq -r .issuer
```

**Federation issuer.** The Anthropic-side resource that registers the cluster's issuer URL and its signing keys.

**Service account (Anthropic).** The resource that a federated pod maps to. It is distinct from the Kubernetes service account under which the pod runs.

**Federation rule.** The resource that matches claims in the pod's token and names the Anthropic service account as its target.

The last three entries are the resources that every Kubernetes federation needs on the Anthropic side. Whoever performs the setup must hold permission to create all three in the Claude Console for their Anthropic organization.